Choosing Claude.ai at sign-in can take a user of Claude Desktop on 3P out of third-party mode. Once the app is outside that mode, a block on user-added plugins set by turning off `userPluginUploadsEnabled` stops applying, since that key covers third-party mode alone. An organization that relies on the plugin block and wants to keep users from leaving the mode this way handles it through the managed-configuration key `deploymentMode`.